**Which latency tradeoff leaves capability alone?**

A team wants faster output from the Claude API but will not accept a smaller model, and it is wary of lowering effort, which trades some capability for fewer tokens. One tradeoff fits those terms because it keeps the same model and charges more money instead. It is fast mode, set through a request's `speed` field, and this is why it comes first among the tradeoffs. The added spending counts against the team's cost limit, and current availability, limits and pricing should be read from the fast mode documentation before it is proposed.